**The trace says `Bearer <REDACTED>`. Is my key missing?**

*New to the `ant` command-line tool here. I ran a command with `--debug`, and the authorization line has no real key in it. Did the CLI send a placeholder to the Claude API?*

No, that line is the normal masked display. The `--debug` flag prints the HTTP request and response to stderr, and the `ant` CLI redacts API keys in that output. The CLI sends your key in the `Authorization` header, so the trace shows the header like this:

```text
Authorization: Bearer <REDACTED>
```

The other headers in a trace of `ant --debug beta:agents list`, such as `Host: api.anthropic.com` and `Anthropic-Beta: managed-agents-2026-04-01`, appear with their values visible.